**What happens to a prefilled Claude Code link if the person hasn't installed the Claude app on their phone?**

The `https://claude.ai/code/new` link opens in their browser instead of the Claude mobile app. The browser reads the prefill parameters for claude.ai/code, and it ignores three of the app's parameters: `branch`, `mode`, and `model`.

Take this link as an example:

```text
https://claude.ai/code/new?repo=acme/web-gateway&branch=main&mode=plan&model=claude-sonnet-5-5
```

In the browser, the `main` branch, Plan mode, and `claude-sonnet-5-5` are all left unapplied. If those choices matter for the task, ask the recipient to install the Claude app for iOS or Android before they open the link.